An IT administrator at a logistics firm gets a request from the finance team, who want to let an AI assistant reach their data on the Monk Finance Platform. Before she approves, she asks what would govern the assistant's access.

The Claude marketplace listing for the Monk MCP server, the connector between AI assistants and a Monk instance, addresses her question. It says that the server provides tools for querying and interacting with a user's data, "with configurability and permissions enforced by security roles." The listing also states that the server maintains control through authentication, authorization and risk mitigation features.

These statements are the listing's own claims about the server. For her review, they point to security roles as the mechanism that enforces permissions and configurability when the tools are used.